A math tutoring app built on Claude leaves students waiting too long for each hint. Its developer has an eval and has been hill-climbing on it: run the eval, change one thing, run again. Round one swapped the model, round two lowered `effort`, round three adjusted `thinking`, and no round has shown how those settings behave together.

When cutting latency is the goal, a dedicated latency search fits better than that loop. The search measures model, effort and thinking together, as whole configurations. It then takes the best of those configurations and tries the other candidate changes on them in combination. A loop limited to one change per round cannot do this. The tutoring developer should therefore plan the latency search before planning any hill-climbing rounds.